`BetaURLPolicy` is the type of a URL policy for the Anthropic Python SDK's browser toolset (`browser_toolset_20260801`). It is imported from `anthropic.tools.browser`, as is `BetaURLContext`. A factory can return one: the inner `policy` below raises `ToolError` unless the scheme is `http` or `https` and the host equals an allowed host or ends with `"." + h`. This is an example, not a production policy.

```py
import re
from urllib.parse import urlsplit
from anthropic.tools import ToolError
from anthropic.tools.browser import BetaURLContext, BetaURLPolicy

def example_policy(allowed_hosts: list[str]) -> BetaURLPolicy:
    hosts = [host for host in (entry.strip().lower().rstrip(".") for entry in allowed_hosts) if host]

    def policy(_context: BetaURLContext, url: str) -> None:
        if re.search(r"[\s\x00-\x1f\x7f]", url):
            raise ToolError("blocked: the address contains whitespace or a control character")
        with_scheme = url if re.match(r"[a-z][a-z0-9+.-]*:", url, re.I) else f"https://{url}"
        parts = urlsplit(with_scheme.replace("\\", "/"))
        host = (parts.hostname or "").lower()
        if parts.scheme not in ("http", "https") or not any(host == h or host.endswith("." + h) for h in hosts):
            raise ToolError(f"blocked: {url} is not on an allowed host")

    return policy
```